**Timing of the `claude-fable-5-1` move in Claude Code**

The move of a saved `claude-fable-5-1` user setting to the `fable` alias happens on a schedule that depends on the plan. On Pro, Max, or Ultra, it occurs the first time you run Claude Code v2.1.321 or later, and the terminal's startup model line can show `(auto-updated)` once. On Team or Enterprise, it waits for your organization's settings, so it may arrive at a later startup or never. There it applies from the next session without an `(auto-updated)` line; run `/model` to check.